Most owners using it run companies of fewer than ten people, and many are solo operators, according to Anthropic. A solo owner is pointed to the Pro plan, while a business with more than one person is pointed to the Team plan; either one runs month to month. This is Anthropic's plan guidance for Claude for small business.